The review-reputation skill belongs to Anthropic's Small Business plugin, published in the GitHub repository anthropics/knowledge-work-plugins. Its reference file, `small-business/skills/review-reputation/reference/response-patterns.md`, opens with a rule about posting: every response to a customer review is drafted for approval and goes live only after the business owner has read it. The reason given is one sentence long: "A public response cannot be taken back." Claude writes the draft, and the owner reads it before anything is posted.